**Which folders the Claude Code Bash sandbox gets in a worktree session**

A relative path to an extra folder could be read as sitting next to the launch folder or next to the worktree. Claude Code 2.1.327, released November 17, 2026, settled this by handing the Bash sandbox the folder beside the launch folder. For paths above the launch folder, `..` for instance, some starts limited both the Bash sandbox and a `--bg` session to the worktree alone. These rules cover `--worktree` launches that pass a relative `--add-dir`.